Nadia is a second-year graduate student drafting a literature review on image segmentation. She wants to know which earlier papers a recent method grew out of, and how competing approaches rank on standard benchmarks.

The Claude marketplace lists a plugin for this kind of work, Papers with Code, at claude.com/marketplace/plugins/papers-with-code. It works through the public Papers with Code catalog. According to its listing, users can search and read AI/ML (artificial intelligence and machine learning) papers, find related work and paper lineage, browse tasks, methods, conferences and organizations, and inspect benchmark leaderboards.

Two of those functions match Nadia's questions. Paper lineage and related work cover the ancestry of the method she is studying, and benchmark leaderboards cover the rankings. To get the plugin, she opens its marketplace page and selects "Add to Claude."